**My plugin skill uses `allowed-tools` and a couple of `!` commands. A skill is a skill, so I can move it to our MCP server unchanged, right?**

No. Claude Code lets a plugin skill use the `allowed-tools` field and `!` commands, but a skill served from an MCP (Model Context Protocol) server supports neither. MCP skills have other unsupported features as well, so check those before you move anything.

If the skill relies on either feature, keep it in the plugin, and remember that people who connect to your server need the plugin too in order to get it. Serving from the MCP server is the right choice when the skill's content depends on the user's account, such as their organization, role, or settings.